**Spawn script, SDK poller, Helm chart: I keep seeing these three together for Claude Managed Agents. Are they alternatives or do they do different jobs?**

They are three ways of reaching one goal, which is running one sandbox per session with self-hosted sandboxes (beta) in Claude Managed Agents. A self-hosted sandbox is where the agent's tool calls execute on your own infrastructure.

Your platform settles part of the choice:

- **Helm chart:** the option to use when your sandboxes run on Kubernetes.
- **Spawn script:** a second way to launch a sandbox for each session.
- **SDK poller:** the third way to launch per-session sandboxes.

If Kubernetes is your target, start with the Helm chart. Otherwise, look at the spawn script or the SDK poller.